**Worked example: two ways to process a claimed work item in Python**

A team runs a `self_hosted` environment for Claude Managed Agents (beta) and claims work with the Python SDK's `work.poller()`, which hands each claimed session to a loop. They compare two ways to run the session's tools in that loop.

**Option A: delegate to `EnvironmentWorker`.** The loop calls `handle_item()` (TypeScript `handleItem()`, Go `HandleItem()`), which handles one claimed item and returns when the worker finishes with its session. `EnvironmentWorker` manages the tool context and toolset. One poller setting has to change. `auto_stop` defaults to `True`, making the poller post a stop signal after the loop body, but `handle_item()` already posts that signal. The team sets `auto_stop` to `False`.

**Option B: use the session tool runner.** `client.beta.sessions.events.tool_runner()` runs one session's tool calls from a list passed as `tools`. The team has to assemble that list, starting with an `AgentToolContext`, the object that defines the working directory and path policy and can download skills. Here `work` is the claimed item:

```python
from anthropic.lib.tools.agent_toolset import (
    AgentToolContext,
    beta_agent_toolset_20260401,
)

async with AgentToolContext(
    workdir="/workspace", client=client, session_id=work.data.id
) as env:
    tools = beta_agent_toolset_20260401(env)
```

The session's skills end up in `/workspace/skills/<name>/`, following the chosen `workdir`.

**What both share.** The concurrency setting is named identically: `max_concurrent_calls` (TypeScript `maxConcurrentCalls`, Go `MaxConcurrentCalls`) is accepted by the tool runner as well as by `EnvironmentWorker`. A team working in TypeScript would call `client.beta.sessions.events.toolRunner()` for option B, and one in Go would call `client.Beta.Sessions.Events.NewToolRunner()` with the list in `Tools`.